# Code review: a "stop the subagents" helper for Claude Managed Agents

The helper should halt working subagents in a multiagent session and leave the primary agent alone. It uses the Python SDK with Claude Managed Agents (beta), where every agent has its own session thread.

**Submitted code**

```python
for thread in client.beta.sessions.threads.list(session.id):
    client.beta.sessions.events.send(
        session.id,
        events=[{"type": "user.interrupt"}],
    )
```

**Comments**

1. The event lacks `session_thread_id`, so each pass interrupts all non-archived threads, including the primary.
2. Adding the ID isn't sufficient. The list returns the primary thread too. Skip the entry whose `parent_thread_id` is `None`.
3. With dynamic workflows, naming a run's thread stops nothing, and interrupts never end a run. Those threads are the only ones with a `workflow_run_id`, so skip them. Don't count on an interrupt to close their pending tool calls, although it closes those of other child threads.
4. State matters. Naming a terminated thread yields a 400 error, and a child idle with `end_turn` or `budget_reached` is unaffected.
5. For logging, label advisors by `agent.type` and other agents by `agent.name`.

**Revised code**

```python
for thread in client.beta.sessions.threads.list(session.id):
    if thread.parent_thread_id is None or thread.workflow_run_id is not None:
        continue
    if thread.status != "running":
        continue
    agent = thread.agent
    label = agent.type if agent.type == "advisor" else agent.name
    print(f"[{label}] {thread.status}")
    client.beta.sessions.events.send(
        session.id,
        events=[{"type": "user.interrupt", "session_thread_id": thread.id}],
    )
```

The revision targets only `running` children outside workflow runs. Keep handling for the 400 response in case a thread terminates between the list call and the send.